**Reasoning carryover into Claude Sonnet 5.6, model by model**

Reasoning carryover is a model's ability to read the thinking blocks that another model left in a conversation. For a conversation that moves to Claude Sonnet 5.6, the outcome depends on where it started:

- From Claude Sonnet 5.5, the reasoning is kept.
- From Claude Opus 5.5, the reasoning is kept.
- From Claude Opus 5, the reasoning is kept.
- From Claude Opus 5.6, the reasoning is not kept.